Tomasz is writing a small internal wrapper around the Claude API's endpoint for viewing an organization's invitations. Before he designs his function signature, he wants to know which arguments exist and which are mandatory.

The endpoint is List Invites (`GET /v1/organizations/invites`) in the beta organization API. It takes six query parameters, and none of them is required. Three control paging: `limit` sets the page size, while `after_id` and `before_id` are pagination cursors that hold an object ID. The other three filter results: `email` narrows by recipient address, `roles[]` by role and `statuses[]` by invite status. The last two are arrays and can be repeated.

Every argument in Tomasz's wrapper can therefore be optional. A typical call sets only a few:

```bash
curl -G https://api.anthropic.com/v1/organizations/invites \
    -d 'limit=50' \
    -d 'statuses[]=pending' \
    -H 'anthropic-version: 2026-10-21' \
    -H "Authorization: Bearer $ANTHROPIC_API_KEY"
```